**Questions Admins Ask About Claude Cowork Settings**

Claude Cowork lets users hand multi-step knowledge work to Claude. Three of the controls around it are separate from one another and have their own conditions.

*What is the unified Claude experience?*
On Enterprise plans it brings Chat and Cowork together, and it is delivered on web, desktop, and mobile.

*Does it depend on "Cowork in the cloud"?*
It does not. Cowork in the cloud is the Enterprise setting, off by default, that an Owner turns on to make Cowork available on web and mobile. The unified experience works without it.

*Can every Enterprise organization use the unified experience?*
Not yet. It is unavailable for now to organizations that have zero data retention, the HIPAA-ready configuration, or customer-managed encryption keys.

*Whom does Cowork in the cloud cover once an Owner enables it?*
Users on a built-in role are covered by the setting itself. For a user on a custom role the setting is not enough, because that user also needs the Cowork in the cloud capability.

*Is computer use on automatically?*
No. On Team and Enterprise plans computer use is in beta, and it remains off until the organization turns it on. Some compliance settings rule it out.

*Where does computer use work on Team and Enterprise plans?*
It works in chats in the unified Claude experience and in Claude Code. Tasks started with the "Cowork" option do not get it.